With the fingerprint recorded and the token loaded, a parking-app engineer needs the actual commands that swap the installer-generated root on the Kubernetes deployment that Claude calls for garage occupancy.

On Helm, a Claude Enterprise MCP tunnel's setup-created certificate authority (CA) is removed by nulling four keys. This can't be undone, and the server certificate can't renew until setup passes. Confirm first that the tunnel has room for a new CA.

```bash
kubectl -n mcp-tunnel patch secret mcp-tunnel \
  -p '{"data":{"ca.crt":null,"ca.key":null,"ca-pending.crt":null,"ca-pending.key":null}}'
```

Immediately upgrade at the recorded chart version and digest, editing nothing else. With Argo CD, start a manual sync instead.

```bash
helm upgrade mcp-tunnel \
  oci://us-docker.pkg.dev/anthropic-public-registry/charts/tunnel:<chart-version>@<chart-digest> \
  -n mcp-tunnel \
  -f values.yaml &&
  kubectl -n mcp-tunnel rollout status deployment/mcp-tunnel &&
  kubectl -n mcp-tunnel get pods -l app.kubernetes.io/component=gateway
```

The last two commands report the rollout and list the gateway pods. If setup fails, fix it and rerun before continuing.